**Q: I assumed sec-default in Claude Code drops a model call from memory as soon as it gets refused. Right?**

No, a refusal keeps it there. The sec-default mod remembers the model's calls so that a mod a person installed cannot carry one out before it is allowed. It forgets a call at `tool.run`, ahead of the hooks beneath, and forgets an earlier call like it at the same time. A call that was refused, answered by a hook, dropped or rewritten away stays remembered until the person's next prompt, and so does one routed to another machine. Queuing a prompt while a call is under way doesn't count: it clears neither that call nor what was rewritten away from it.